Three weeks into a sailing trip, a voyage-log assistant's conversation has grown long for the second time. It already opens with a summary, and the developer is considering stacking a second summary behind the first.

Stacking is wrong, because requests must carry exactly one `compaction` block. With on-demand compaction, a Claude API beta (header `compact-2026-09-04`), a conversation that begins with a block is compacted by sending the `compaction` parameter again. The new block summarizes the old summary and everything after it, and from then on only the newest block is sent.

In Python, with `history` starting with the old block:

```python
summary = client.beta.messages.create(
    model="claude-opus-5-6",
    max_tokens=16000,
    betas=["compact-2026-09-04"],
    messages=history,
    compaction={"type": "summarize"},
)
if summary.stop_reason == "compaction":
    history = [{"role": "assistant", "content": summary.content}]
```